**Why the system prompt needs only one breakpoint**

The system prompt and tool definitions of a computer use agent form a stable prefix that never invalidates, so marking it several times for caching gains nothing over marking it once. This matters because the supply is small: the Claude API allows four cache breakpoints altogether. Anthropic makes this point in "Best practices for computer and browser use with Claude," published May 13, 2026, where it notes that prompt caching pays off only if a breakpoint sits on content that will recur on later turns.